**Which key styles which part of the conversation**

To restyle your own messages in the Claude Desktop app's Code tab, a Claude Code mod sets `UserMessage`; for each block of text in Claude's replies, it sets `AssistantMessage`. A tool call's row belongs to `ToolUse`. Headings in replies follow the reply's font unless `Heading` is set. The words on both sides of the conversation follow `Text`, except for a property that `UserMessage` or `AssistantMessage` also sets. All five are keys of the `style` object passed to `$.theme.set`, which needs Claude Code v2.1.329 or later.